**Action keys of the MCP Inspector TUI: `c`, `d`, `/`, `+`, `y`, `w`**

These keys drive common actions in the MCP Inspector TUI, the terminal interface of the Model Context Protocol Inspector:

| Key | Action |
| - | - |
| `c` | Connect to the selected server |
| `d` | Disconnect |
| `/` | Filter the current list (`Enter` keeps the filter, `Esc` clears it) |
| `+` | Open the details pane full screen |
| `y` | In a details dialog, copy the value |
| `w` | In a details dialog, save the value to a file; also saves a tool's result |